"`thinking` or `redacted_thinking` blocks in the latest assistant message cannot be modified" appears in a Claude API 400 `invalid_request_error` that can occur when a request's thinking blocks don't match what the API returned. The message opens with the offending block's position, for example `messages.1.content.0`. With tool use, pass back every `thinking` and `redacted_thinking` block from the assistant turn exactly as received, including one whose `thinking` field is empty. A filter on block type must keep both types.